**Setting up the local connector and limiting Claude's access**

An administrator who wants Claude Desktop on third-party inference to reach Microsoft 365 from users' own devices configures the local connector, the option included in the desktop app. Setup requires two values from the organization, supplied as `tenantId` and `clientId`. Deciding what Claude is allowed to read and write in Microsoft 365 is a separate choice, which the administrator makes through the `scope` and `toolPolicy` settings.